*Graham v. John Deere Co.*, 383 U.S. 1 (1966) is the case that the `/claim-chart` skill in Anthropic's claude-for-legal repository cites for secondary considerations in patent obviousness under §103. The skill lists five of them: commercial success, long-felt need, failure of others, industry praise and copying. Claude is told to flag these on an invalidity chart, together with the motivation to combine references and the reasonable expectation of success.